Mei, a platform lead, asked Claude Code in her team's style file to retain its coding guidance. Her teammates use different models, and she wants the setting to mean the same thing for all of them.

The file is a custom output style, and the field in question is this frontmatter line:

```yaml
keep-coding-instructions: true
```

Whether it does anything depends on the system prompt. Claude Code uses either its full system prompt or a shorter one, and the model determines which. The full prompt has a section of built-in software engineering instructions, which a custom style drops unless the field is `true`. The shorter prompt never contains that section, so the field has no effect there.

To rely on the field, Mei has each teammate set `CLAUDE_CODE_SIMPLE_SYSTEM_PROMPT` to `0`. That value selects the full prompt on any model.